**Carrying team settings over to a two-team developer**

If the platform team's policy and the data team's policy in Claude apps gateway configure anything beyond the list of allowed models, those settings should be duplicated for developers who work for both teams. By default the gateway applies the first policy that matches, and for these developers that is the entry placed at the top for their shared identity provider group. So when adding the policy for a pair group like `team-platform-and-data` to `gateway.yaml`, include the extra settings from both single-team policies.